During a budget meeting, the office manager of a landscaping company is asked what sort of technology Claude actually is. He has been telling colleagues it is "some kind of smart program," and the owner wants a proper name for it before the team discusses it further.

The accurate answer is that Claude is a large language model, usually abbreviated LLM. Large language models like Claude fall under generative AI, the kind of artificial intelligence that creates new content instead of only analyzing what already exists.

If the owner follows up by asking how such a model works, the manager can point to the video in Claude Academy's "Generative AI fundamentals" lesson, part of the AI Fluency Framework Foundations course. It walks through how LLMs like Claude work and the technological journey that made them possible.